# Code review: reading a child organization's plugin marketplace

A pull request adds a shell script for a Claude Enterprise parent organization. The script calls Get Plugin Marketplace in the Claude Plugins API, using a `read:org_audit` Admin API key that was created for all of the parent's linked organizations and has no organization of its own.

```bash
curl https://api.anthropic.com/v1/organizations/plugin_marketplaces/$MARKETPLACE_ID \
    -H "Authorization: Bearer $ANTHROPIC_API_KEY"
```

**Comment 1: a required header is missing.** The script sends neither `anthropic-beta: ce-plugins-2026-09-01` nor `anthropic-version`. Skipping the beta header is allowed, since it is optional, but a request without it must send `anthropic-version`. The basic form of this call is the same URL and bearer token plus `-H 'anthropic-version: 2026-10-21'`.

**Comment 2: `organization_id` is missing.** Because this key has no organization of its own, it must always pass that query parameter. The parameter also selects the target: a `read:org_audit` or `read:compliance_org_data` key made for all of a parent's linked organizations uses it to read one of the parent's child organizations.

**Comment 3: check the value's format.** Supply the child's UUID or its `org_`-prefixed ID. Anything else is answered with a 400. A 404 results when the organization is not a child of the key's parent, or when the Plugins API is not available there, as with Claude Platform (Claude Console) organizations and those with HIPAA readiness enabled.

Revised version:

```bash
curl "https://api.anthropic.com/v1/organizations/plugin_marketplaces/$MARKETPLACE_ID?organization_id=$ORG_ID" \
    -H 'anthropic-version: 2026-10-21' \
    -H "Authorization: Bearer $ANTHROPIC_API_KEY"
```